Putting a third-party `ssh.exe` at the front of the Windows `PATH` never makes Claude Desktop connect to SSH remote session hosts with it. To use an OpenSSH client from outside Microsoft, an administrator names that client in the device's settings, which requires Claude Desktop version 3.6556.1 or newer. This option is meant for single-user devices and shouldn't be used on shared ones. The OpenSSH client that comes with Git for Windows is one client that can be named this way.